**Worked example: bundling static resources in an Agent Skill**

A team is building an Agent Skill named `data-analysis`. An Agent Skill is a directory whose one required file is `SKILL.md`. Besides the instructions, the team has a document template for the final report, a lookup table, a schema, an example diagram and a page of notes for maintainers.

**Sorting the files.** The optional `assets/` directory is meant for static resources, which the Agent Skills specification groups as templates (document templates, configuration templates), images (diagrams, examples) and data files (lookup tables, schemas). The report template is a template, the diagram is an image, and the lookup table and schema are data files, so all four go into `assets/`.

The maintainers' notes fit no convention neatly. They can stay in the skill directory, which may contain any files and directories beyond `SKILL.md`. The names `scripts/`, `references/` and `assets/` are recommendations for organizing common content, and since this skill has no executable code, the team creates no `scripts/` directory.

**When the files load.** Agents load a skill in stages, and resources are the last stage: files such as those in `scripts/`, `references/` or `assets/` are loaded only when required. The schema therefore stays unloaded until a task needs it.

**Checking the result.** The frontmatter reads:

```markdown
---
name: data-analysis
description: Analyzes tabular data and writes a report. Use when the user asks for data analysis.
---
```

The team then runs the `skills-ref` reference library from the `agentskills/agentskills` GitHub repository:

```bash
skills-ref validate ./data-analysis
```

This confirms whether the `SKILL.md` frontmatter is valid and follows all naming conventions.